**Usage and Cost Analytics API: span limits per request**

The Usage and Cost Analytics API, in beta on Claude Platform, caps the period that one request can cover. On both `/v1/organizations/analytics/usage` and `/v1/organizations/analytics/cost`, the range from `starting_at` to `ending_at` can be at most 31 days. Setting `time_bucket_width=1m`, which splits rows into one-minute buckets, lowers the cap to 24 hours. A request that groups by claude.ai project or project tag is a special case, with its own limits on the range, the time bucket, and `ending_at`.